**What the Sentry connector can do**

Sentry's connector for Claude has five capabilities named in its Claude marketplace listing. According to that listing, it can access Sentry Issue and Error details, create projects, query for project information, trigger a Seer Issue Fix run, and retrieve solutions. The Seer Issue Fix run is the step that generates root cause analysis. The listing frames these capabilities as a way to use Sentry context to debug applications faster.